**MCP Apps as part of the Claude conversation**

An MCP App is an interactive interface that shows up inside the flow of a conversation with Claude. Anthropic's design guidance asks developers to treat the app as an extension of that conversation, as opposed to a separate application sitting next to it. The app's job is to let a user accomplish a meaningful task without breaking flow.

Four principles follow from this idea:

- **Conversational.** The app fits naturally into dialogue and doesn't force users to learn new interaction patterns.
- **Contextual.** The arguments that Claude passes to the app's tool inform what the app displays and when.
- **Integrated.** Styling and conventions are inherited from the containing environment.
- **Adaptive.** Variable sizing, mobile viewports and diverse accessibility needs are handled gracefully.

The same idea determines which tasks suit the format. An MCP App works best when the user can finish the task inside the conversation. Data analysis, document review and project coordination fit naturally into dialogue. Communication and collaboration context works well too, for example message search results, conversation threads and team member profiles. Booking, ordering and scheduling qualify because each has a clear start and end. Two broader categories complete the list: information that users can act on immediately, and functionality that meaningfully extends Claude's capabilities.

Designers don't have to begin from an empty canvas. The Figma UI kit for MCP Apps for Claude, at https://www.figma.com/community/file/1597641111449594397/mcp-apps-for-claude, offers components and patterns to start from.